**How to cache tools and a system prompt in the Claude API (Python)**

Prompt caching lets the Claude API store repeated request content and read it back on later requests. You mark what to cache with a `cache_control` field. In the steps below, `params` is the dictionary of request parameters, `tools` is your list of tool schemas, and `system` is your system prompt string.

**Step 1: Mark the last tool.** Tool schemas are cached by adding `"cache_control": {"type": "ephemeral"}` to the final tool in the list. Copy the list and that tool first, so your original definitions stay unmodified:

```python
if tools:
    tools_clone = tools.copy()
    last_tool = tools_clone[-1].copy()
    last_tool["cache_control"] = {"type": "ephemeral"}
    tools_clone[-1] = last_tool
    params["tools"] = tools_clone
```

Assigning to `tools[-1]["cache_control"]` directly would also work, but the copies prevent issues if you reorder the tools later.

**Step 2: Restructure the system prompt.** Turn the plain string into a text block, which is the structured format that supports caching:

```python
if system:
    params["system"] = [
        {
            "type": "text",
            "text": system,
            "cache_control": {"type": "ephemeral"}
        }
    ]
```

**Step 3: Check the usage figures.** Send the request twice with identical content. In the first response, `cache_creation_input_tokens` reports how many tokens Claude wrote to the cache. In the second, `cache_read_input_tokens` reports the same number of tokens read back. If you edit the cached content and send the request again, new cache creation tokens appear. A marker writes nothing when the content up to it is under the minimum cacheable length.